**Does the Claude Code Analytics API cover every deployment?**

*Not all of our Claude Code usage runs on the Claude API, and one group uses Claude Platform on AWS. Will the Claude Code Analytics API roll all of it into one report?*

It won't. The Claude Code Analytics API tracks only Claude Code usage on the Claude API, so other deployments aren't part of its results. A report built from it represents the Claude API portion of your usage, specifically what was authenticated against your Claude Console organization.

The group on Claude Platform on AWS has a different place to look: they can view Claude Code usage on the **Usage** page in the Claude Console.